**I've got several hundred documents that all need the same review. Is that a job for ordinary subagents in Claude Managed Agents, or is there something better?**

Use a dynamic workflow run. Dynamic workflows are part of the `multiagent_20261001` configuration on a Managed Agents (beta) coordinator agent, and a run copes with many-piece work better than a roster, the list of agents that the coordinator spawns directly. Reviewing hundreds of documents is one of the typical cases, along with cross-checking a large number of sources and repeating one step across many items. Workflows are on by default for this type, so the main thing to add is a line in the coordinator's `system` prompt saying that a bulk document review should start a workflow run.